**Q: We have our own retrieval system and are wondering whether to pair it with Claude. Has a large company done that, and did it change their results?**

SK Telecom (SKT) did. According to Anthropic's case study, SKT integrated its in-house RAG model with Claude for end-to-end retrieval-augmented generation. RAG, short for retrieval-augmented generation, means retrieving relevant material and using it when generating an answer. Eric Davis, Head of AI Tech Collaboration Group at SKT, called the pairing "a killer combination." The case study reports that the integration boosted the performance of SKT's Telco LLM (large language model) from 3.3 to over 4.3, and it calls this a major achievement in the Korean market, where efficiency and customer service standards are exceptionally high.